The Invoices section of Settings > Billing (claude.ai/settings/billing) is where a subscriber to a web-purchased Claude Pro, Max, or Ultra plan can open any invoice from the account. The steps are:

1. Go to Settings > Billing.
2. Find the Invoices section.
3. Click "View" next to the invoice to open.

Plans bought through Claude for iOS or Claude for Android have their receipts in the app store account instead.